IAM, short for identity and access management, is among the access controls of a cloud account. When Claude is used on a cloud platform, those cloud account controls determine who can use it. An administrator managing access to Claude on a cloud platform therefore works with the cloud account's controls and consults the guidance for that particular platform.